`anthropic::platforms` holds the cloud platform modules of the Anthropic Rust SDK (beta). Using one takes two steps: turn on the platform's Cargo feature, an optional part of the crate, and then import the module. Five features add these clients: `bedrock`, `aws`, `vertex`, `google-cloud` and `foundry`. With `vertex`, for Claude Models on Google Cloud (Google managed), the steps look like this:

```bash
cargo add anthropic --features vertex
```

```rust
use anthropic::platforms::vertex;

#[tokio::main]
async fn main() -> anthropic::Result<()> {
    let client = vertex::ClientBuilder::from_env()
        .region("global")
        .project("my-project")
        .build()?;
    Ok(())
}
```